Sven hands a refactoring job to a Claude Code background session before leaving the office. He wants to know where the results will be in the morning and whether his repository's git conventions will be respected. He also plans to branch a second session off to try another approach without disturbing the first.

Claude Code 2.1.221 changed background sessions in four ways. They commit and push to preserve work, open a draft PR only when the task calls for one, follow the git instructions in the user's CLAUDE.md, and always end by reporting where the work lives. Sven's conventions belong in CLAUDE.md.

For the second attempt he uses `/fork`. Since 2.1.221, a forked session creates a new worktree of its own instead of working in the original session's checkout.